**Let the existing file pick the specifier**

The convention already used in a dependency file decides how to ask for the 1.x Python SDK for the Claude API. Reaching 1.x requires editing the old 0.x line, and the edit should not introduce a new pinning style. The mapping is:

- Range style: `anthropic>=1,<2`
- Compatible-release style: `anthropic~=1.0`, or `^1.0` in Poetry
- Exact pins: `anthropic==<latest 1.x>`, with the newest 1.x version number filled in

Each form targets the same package, `anthropic`.